A developer at a property management firm, Tomasz, sends tenant emails to Claude through the Claude API with the opener "Here's an email, see what you make of it." That sentence could be asking for a summary, a reply or an opinion, and he has trouble saying what a better version should aim for.

Anthropic's "Building with the Claude API" course gives two key principles for the first line of a prompt: clarity and directness. Together they mean using simple language that leaves no room for ambiguity about what Claude should do. Clarity covers plain wording and an exact statement of the task. Directness covers structure, with an instruction in place of a question. Tomasz wants replies, so his first line becomes "Write a reply to the tenant email below." Only one reading of that sentence is possible.